# Launch checklist: progress updates on the three Amazon-based platforms

Use this list before shipping an agent that shows progress updates, the notes that Claude writes between tool calls to tell a watcher what it found and what comes next. The feature is in beta on all three platforms below. It runs through the Messages API with `thinking.display` set to `"updates"` and needs the beta `thinking-display-updates-2026-08-18`.

**1. Write down exactly which platform the agent calls.** Amazon Bedrock, Amazon Bedrock (bedrock-runtime) and Claude Platform on AWS have separate model lists.

**2. Confirm that the model is on that platform's list.**

- *Amazon Bedrock* has five: Claude Fable 5.1, Mythos 5.1, Fable 5, Opus 5.5 and Sonnet 5.5. Claude Fable 5.2, Mythos 5.2, Opus 5.6 and Sonnet 5.6 are absent.
- *Amazon Bedrock (bedrock-runtime)* has nine: Claude Fable 5.2, Mythos 5.2, Fable 5.1, Mythos 5.1, Fable 5, Opus 5.6, Opus 5.5, Sonnet 5.6 and Sonnet 5.5.
- *Claude Platform on AWS* has seven: Claude Fable 5.2, Fable 5.1, Fable 5, Opus 5.6, Opus 5.5, Sonnet 5.6 and Sonnet 5.5. Neither Claude Mythos 5.2 nor Mythos 5.1 is included.

**3. On bedrock-runtime, put the beta in the request body.** It goes in the `anthropic_beta` array. The relevant JSON fields look like this:

```json
{
  "anthropic_beta": ["thinking-display-updates-2026-08-18"],
  "thinking": {"type": "adaptive", "display": "updates"}
}
```

**4. Recheck the list before a model upgrade.** A move from Claude Opus 5.5 to Opus 5.6 keeps support on bedrock-runtime and on Claude Platform on AWS, but it leaves the Amazon Bedrock list.

**5. Record the data handling status.** Progress updates are eligible for zero data retention, with `/v1/messages` used with `thinking` as the applicable endpoint. Restrictions apply to Covered Models.